**Decoding "Azure AI Foundry requests"**

```text
The `fallbacks` parameter is not supported for Azure AI Foundry requests.
```

In this 400 `invalid_request_error`, "Azure AI Foundry" refers to Microsoft Foundry under another name. The message says that server-side fallback, the beta in which the API retries a refused Claude request on a different model, is unavailable on that platform. Client-side fallback or a retry of your own takes its place there.